**Assertions from control matrix to workpaper in the sox-testing skill**

The sox-testing skill, part of the Finance & Accounting plugin in Anthropic's anthropics/knowledge-work-plugins repository, links each SOX 404 control to the assertions it addresses. The mnemonic CEAVOP lists them. Completeness means all transactions are recorded, and Existence/Occurrence means the transactions actually occurred. Accuracy concerns amounts being correctly recorded, while Valuation concerns assets and liabilities being properly valued. Under Obligations/Rights, the entity has rights to its assets and obligations for its liabilities. Presentation/Disclosure means items are properly classified and disclosed.

Assertions first appear in the control matrix. Once a control area is chosen, the skill directs Claude to identify its key controls and tabulate them by control number, description, type (manual, automated or IT-dependent), frequency (daily, weekly, monthly, quarterly or annual), key or non-key status, risk (high, medium or low) and, in the last column, assertion.

They appear again in the testing workpaper created for each control. The template's header records the control ID, description, owner (a role or title that the tester fills in), type, frequency, whether it is a key control, the relevant assertions and the testing period. The test objective follows: to determine whether the control operated effectively throughout the testing period. Below it come the test procedures, the expected evidence, and a results table with Pass/Fail entries for each sample. An exceptions table captures each exception's description, root cause, compensating control and impact. The template ends with a conclusion and with "Tested by" and "Reviewed by" sign-offs.

The skill does not provide audit or legal advice, so these workpapers should be reviewed by qualified financial professionals before they are used in audit documentation.